Clicking through a deployment screen in Microsoft Foundry, the developer of a hotel-review digest is tempted to accept every default for Claude Sonnet 5.6. A colleague on a different Azure subscription mentions that the default choice wasn't offered to her at all.

On Microsoft Foundry, Claude Sonnet 5.6 is deployed with **Custom settings**, and the developer chooses a hosting option there. The hosting option determines where prompts are processed, so it deserves a deliberate choice.

The default option is **Hosted on Azure**, and it has two limits. It doesn't support some features, and it isn't available to every Azure subscription, which can explain what the colleague saw. Before settling on it, the developer confirms that the subscription can use it and that it supports the features the digest relies on. The model ID on Microsoft Foundry is `claude-sonnet-5-6`.